A question about blockchain data can be answered in Claude by running SQL against Allium's data. The Allium plugin, listed in the Claude marketplace, supplies a command for that purpose. According to the listing, the command answers a blockchain data question, and SQL against Allium is how it reaches the answer. Its name is:

```
/allium-query
```